# How to Review a Record in the ai-governance-legal AI Inventory

The `/ai-inventory` skill in the ai-governance-legal plugin (GitHub repository anthropics/claude-for-legal) describes its EU AI Act inventory as a registry for the lawyer. A reviewing lawyer can read a record in four passes.

**1. Confirm the status and the EU link.** The `status` field should hold `planned`, `in_development`, `in_production` or `deprecated`. A value of true in `eu_nexus` means the system is deployed in, offered in, or affects people in the EU/EEA.

**2. Check role and tier against the permitted values.** For `role`, the options are `provider`, `deployer`, `importer`, `distributor`, `authorized_rep` and `product_manufacturer`. For `tier`, they are `prohibited`, `high_risk`, `limited`, `minimal`, `gpai` and `gpai_systemic`, where GPAI means general-purpose AI.

**3. Verify the basis for the tier.** The skill asks Claude for one sentence in `tier_basis` that cites the article or Annex entry that matched and is tagged `[verify against current AI Act text]`. The cited provision should be compared with the Act as it currently reads.

**4. Handle obligations separately.** The inventory has no built-in table that turns role and tier into obligations. The skill explains this choice by pointing to the complexity of article mapping while the AI Act phases in through 2027, to the danger that a confident but wrong statement of a compliance obligation ends up in a board memo, and to the lawyer's ownership of the obligation analysis. Asking about a system's obligations starts an analysis in conversation tagged `[verify]`, and `/ai-governance-legal:aia-generation` produces the formal impact assessment if one is needed.